**Q: claude-cookbooks chief of staff agent, `budget-impact` command: what does the analysis cover?**

Six things. The `budget-impact` slash command, part of the Claude Agent SDK recipes in anthropics/claude-cookbooks, asks for a comprehensive analysis of a decision and numbers its parts in the prompt:

```
Provide a comprehensive analysis including:
1. Total cost (one-time and recurring)
2. Impact on monthly burn rate
3. Change in runway (months)
4. ROI analysis if applicable
5. Alternative options to consider
6. Risk factors
```

A few details in that list matter. Total cost includes both one-time and recurring spending. Burn rate is considered per month, and the change in runway is expressed in months. The ROI (return on investment) analysis is conditional: the command requests it only if applicable. The last two parts ask for alternative options and risk factors.